Hana leads a small mobile team with two weeks to ship a prototype for remote music lessons. Her engineer says the video library can report many kinds of happenings and asks which ones deserve attention first.

For a Flutter app on the Zoom Video SDK, the partner-built Zoom plugin in Anthropic's knowledge-work-plugins repository gives a short list in its "Event Handling Pattern" example. The typical events to prioritize are:

- session join/leave
- user join/leave/video/audio status
- share status
- error and subscribe-fail events
- chat/command channel events

The list covers failures as well as normal activity, since error and subscribe-fail events sit alongside joins and leaves. Hana turns the five lines into tickets. Each one becomes a set of `EventType` values mapped to handlers, which is how the same example says events should be wired up.